After switching from a Developer API key to an access token, the developer of a train-delay notifier swapped only the value in his hand-written HTTP request. The token now sits in `x-api-key`, where the key used to be, and he wonders whether that is right.

It is the wrong header. In the Claude API, `x-api-key` is an optional legacy fallback that takes only a Developer API key, and access tokens don't go in it. The header for direct HTTP requests that call Claude is:

```
Authorization: Bearer <token>
```

Here `<token>` can be either an access token or a Developer API key, so this one header serves both kinds of credential. `Authorization` is required unless `x-api-key` is set. The notifier should drop `x-api-key` and send the access token after `Bearer`.